# A plugin whose README is mostly commands

Ingrid built a plugin that formats recipe files, and she wants it listed in the Claude plugin directory. Her README is one sentence of introduction followed by a long block of setup commands. When she selects **Validate** in the developer portal at claude.ai/directory/manage, the report stops her with **README too short**.

The directory shows a plugin's README as the listing's description, so validation requires one. The README has to be in the plugin folder, the folder that contains `.claude-plugin/plugin.json`, and it needs at least 40 words. Words inside code blocks don't count, which is why Ingrid's commands didn't help. The preferred file name is `README.md`. With no README at all, the finding is **README missing**. Both findings block submission, so Ingrid writes a few paragraphs of ordinary prose about what the plugin does and validates again.